**How the Agent Proxy finds its key and certificates**

Each file in `/etc/agent-proxy` that Claude Code's self-hosted Agent Proxy (public beta) reads is matched to an `Environment=` line in the `agent-proxy.service` systemd unit on the Linux VM. When a path differs on your machine, change the matching variable.

| File | Variable |
| :- | :- |
| `/etc/agent-proxy/tls.crt` | `SELF_HOSTED_AGENT_PROXY_TLS_CERT_FILE` |
| `/etc/agent-proxy/tls.key` | `SELF_HOSTED_AGENT_PROXY_TLS_KEY_FILE` |
| `/etc/agent-proxy/interception-ca.pem` | `SELF_HOSTED_AGENT_PROXY_CA_FILE` |
| `/etc/agent-proxy/agent-proxy-key` | `SELF_HOSTED_AGENT_PROXY_KEY_FILE` |

The CA variable points at the interception certificate authority's `.pem` file, which combines key and certificate, and not at `serving-ca.crt`.